A developer hoping to display the agent's reasoning in Claude Managed Agents (beta) will find no reasoning text in the event tied to extended thinking. That event, `agent.thinking`, can drive a progress indicator, since all it conveys is forward progress. The response content to display arrives as blocks in `agent.message`. A separate notice, `agent.thread_context_compacted`, appears when history was compacted so that it fits the context window.